`/code-review` is a built-in skill in Claude Code, invoked as a slash command. It reviews the current diff and reports its findings without editing any files. Anthropic uses it as an example of how skills work: the skill defines the playbook, so the same structured approach is followed every time it is invoked.